# Troubleshooting: a Claude Code cache lifetime setting seems to have no effect

**Symptom.** You set a prompt cache lifetime in `settings.json`, but some or all Claude Code requests appear to use a different one.

**Check the version.** The keys `promptCacheTtl` and `subagentPromptCacheTtl` need Claude Code v2.1.242 or later.

**Check that you set the right key.** `promptCacheTtl` handles the main conversation, and `subagentPromptCacheTtl` handles the requests that it doesn't. A key left unset gives its requests their default lifetime. To decide the lifetime of every request, write both. This example asks for an hour on the main conversation and five minutes on subagents:

```json
{
  "promptCacheTtl": "1h",
  "subagentPromptCacheTtl": "5m"
}
```

**Check for a per-session override that outranks the key.** The order differs in the second and third places:

| Rank | Main conversation | Outside the main conversation |
| :- | :- | :- |
| 1 | `FORCE_PROMPT_CACHING_5M` | `FORCE_PROMPT_CACHING_5M` |
| 2 | `CLAUDE_CODE_PROMPT_CACHE_TTL` | `CLAUDE_CODE_SUBAGENT_PROMPT_CACHE_TTL` |
| 3 | `promptCacheTtl` | `subagentPromptCacheTtl` |
| 4 | `ENABLE_PROMPT_CACHING_1H` | `ENABLE_PROMPT_CACHING_1H` |

If `"1h"` is being ignored, look first for `FORCE_PROMPT_CACHING_5M`, which takes precedence over everything else, and then for the rank 2 override of the affected group. The reverse case also happens: `ENABLE_PROMPT_CACHING_1H` asks for the one-hour lifetime on every request, but it ranks last, so a `"5m"` value in either settings key wins over it for that key's requests.

**Before switching to an hour.** The `"1h"` lifetime keeps the cache warm through longer pauses, but each cache write is billed by the API at a higher rate than under `"5m"`.